`agent_with_overrides` is a form of the `agent` parameter on Claude Managed Agents session creation, shaped `{type: "agent_with_overrides", id, version?, ...}`. It references an existing agent by `id` and overrides that agent's `model`, `system`, `tools`, `mcp_servers` or `skills` for the new session only. The question mark on `version` marks it as optional in this form. The parameter's other two forms are the string shorthand, which uses the latest version, and the pinned `{type: "agent", id, version}` object.